A technical writer at a software vendor has a first test score for the Claude prompt that drafts his release summaries. The number is low, and he is staring at the text with no idea what to change first.

Once a baseline evaluation score exists, Claude Academy's "Claude with Amazon Bedrock" course recommends applying prompt engineering techniques systematically. It names these examples:

- Being more specific.
- Adding output formatting requirements.
- Using structured prompts.
- Implementing multi-shot examples, meaning several examples included in the prompt.

Each technique should improve the evaluation score, which gives measurable progress toward the goal. He picks one, such as stating the format a summary must follow, and evaluates the prompt again to verify better performance. Then he moves to the next technique and repeats the same apply-and-re-evaluate loop.